A QA engineer on a company-issued laptop sets `ANTHROPIC_AUTH_TOKEN` to try her team's new LLM gateway. Claude Code responds with `This machine's managed settings require a first-party login`.

Managed settings are configuration an administrator distributes to machines. When they include `forceLoginMethod` or `forceLoginOrgUUID`, they cannot coexist with `ANTHROPIC_API_KEY`, `ANTHROPIC_AUTH_TOKEN`, or `apiKeyHelper`, and her token triggered that conflict. The wording differs in one case: Claude Code shows `Administrator policy requires a Cloud gateway sign-in` when managed settings set `forceLoginMethod` to `"gateway"` or also set `forceLoginGatewayUrl`.

She can remove her token and use the sign-in the managed settings require. Keeping the gateway credential depends on her administrator removing `forceLoginMethod`, `forceLoginOrgUUID`, and `forceLoginGatewayUrl`.